After you decline a project MCP server in Claude Code's approval dialog, two things change. The server, which is defined in the project's `.mcp.json` file, is shown with a status of rejected, and Claude Code records your choice in `.claude/settings.local.json`. To find that record, open the local settings file and look for the `disabledMcpjsonServers` key, an array of rejected server names.